**Why am I getting 429s from the Claude API when my dashboard shows I'm nowhere near my token limits?**

Most likely you hit a ramp limit. Besides the input tokens per minute (ITPM) and output tokens per minute (OTPM) rate limits, the Claude API restricts how quickly your organization's token usage on a given model can grow. When usage climbs sharply, requests can fail with a 429 error even though you still have ITPM and OTPM headroom.

The jump doesn't have to last long. A cluster of requests fired within a few seconds can be treated as a sharp increase too, so check whether a job or a set of workers started all at once just before the errors appeared.